A five-person team keeps a wiki page of setup steps so that each developer can give Claude Code their room booking tools. People clone the repository to different folders, and the pasted paths keep breaking.

The tools come from an MCP server, a program that gives Claude tools, and project scope replaces most of that page. One developer runs this in the repository's root folder:

```bash
claude mcp add --scope project rooms -- \
  uvx --from "mcp[cli]==2.4.0" mcp run path/to/server.py
```

Claude Code saves the server in `.mcp.json` in that root folder, and the team commits the file so that every clone has it. The path to the Python server file is relative, which lets the command work wherever a teammate cloned the repository. Claude Code runs the command on each teammate's own computer whenever they start a session there.